When a service follows RFC 7523 and wants a signed JSON Web Token (JWT) before it issues an access token, Claude Tag can do the signing and the exchange. It uses RS256, sends the JWT to `token_endpoint`, and places the resulting access token in the `Authorization` header. Each JWT lasts 300 seconds unless the integer `jwt_lifetime_seconds` says otherwise. In the Claude Tag API (beta, Claude Enterprise organizations only), choose this behavior with the credential type `oauth2_jwt_bearer`.